A travel agency's agent refreshes destination guides on a weekly schedule under a per-run spending cap. For the busy season, the developer wants no cap at all and is tempted to enter an absurdly large number, worried that dropping the limit would be permanent.

Scheduled deployments in Claude Managed Agents (beta), which start agent sessions on a cron schedule, let the `budget` be removed outright by sending `"budget": null`. In the Python SDK:

```python
client.beta.deployments.update(deployment.id, budget=None)
```

TypeScript uses `budget: null`, Ruby `budget: nil`, Java `.budget(Optional.empty())`, C# `Budget = null`, and the CLI `--budget null`.

Removal is reversible here. Unlike with a session, a budget can be set on the deployment again later, so the agency can restore its cap when the season ends. Budget changes on a deployment apply to runs started afterward, and a session already running keeps its original cap.